How much paint does a wall need? A home-improvement estimator lets Claude call a Go function with the wall's width and height, and the developer expects to find those two numbers ready to read on the reply.

They arrive as JSON. In the Claude Go SDK, `block.Input` on a content block is a `json.RawMessage`, not the parsed value. Inside a manual tool-use loop on the Claude Messages API, take the `anthropic.ToolUseBlock` variant, read the raw JSON string with `variant.JSON.Input.Raw()`, and pass it to `json.Unmarshal` with a struct whose `json` tags match the tool's input properties.

```go
switch variant := block.AsAny().(type) {
case anthropic.ToolUseBlock:
    var in struct {
        Width  int `json:"width"`
        Height int `json:"height"`
    }
    if err := json.Unmarshal([]byte(variant.JSON.Input.Raw()), &in); err != nil {
        log.Fatal(err)
    }
    fmt.Println(in.Width * in.Height)
}
```

Here `block` is one item of `resp.Content`.